**Can I deploy the quickstart browser driver?**

*A teammate found a browser driver in Anthropic's quickstarts repo and wants to ship it as is. Is it meant for that?*

It isn't production code. The example at `github.com/anthropics/claude-quickstarts/tree/main/browser-toolset` is a minimal driver for the browser toolset in Anthropic's SDKs (a beta feature), written in both Python and TypeScript. It controls Chromium through the Chrome DevTools Protocol. Read it to see how a driver for Claude's browser use tool fits together. For something you intend to deploy, either write your own driver for the SDK toolset or begin from a partner's driver.